**Streaming a response in the TypeScript, Python or Ruby SDK**

To receive a Claude API response incrementally and still end up with the assembled final message, call `messages.stream()` in the TypeScript, Python or Ruby SDK. That helper is the recommended way to stream in those three languages, and it gathers the server-sent events for you. Underneath, it turns on the boolean `stream` request parameter, which, when you set it to `true` yourself, makes the SDKs hand back the raw event stream.